`install_apps.py` is the app-installation script of the m5-onboard skill in Anthropic's cwc-makers plugin for M5Stack devices. It pushes a directory of `.py` files into the device's `/flash/` through the paste-mode REPL, the mode that accepts a multi-line block at once. Before overwriting `boot.py`, it backs that file up as `boot_uiflow.py`. When the bundle being installed ships a root `main.py`, the script also writes the `boot_option` NVS key.